**How do I get into and out of the detailed transcript view in Claude Code? Also, some keys that work in there for my coworker do nothing for me.**

`Ctrl+O` toggles the transcript viewer, the view that shows detailed tool usage and execution. To leave it, press `q`, `Ctrl+C`, or `Esc`. All three exit keys can be rebound through the `transcript:exit` action.

The mismatch with your coworker probably comes from the renderer. Several viewer shortcuts, such as `[` and `v`, require fullscreen rendering, while `Ctrl+E` (show all content) is available only in the classic renderer. Run `/tui` with no argument to see which renderer is active, and compare the result with your coworker's.